**The agent configuration of a live session: what moves and what stays**

The agent configuration attached to a Claude Managed Agents session (beta) splits into two groups once the session exists. Its `tools` and `mcp_servers` arrays can still be updated, provided the session's status is `idle` and no workflow run is open. Everything else keeps the value it had at creation: the `model`, together with any `inference_geo` pin inside the model configuration, the `system` field, and `skills`. No third field joins the mutable group, so an update after creation can only reshape the tools and the MCP servers.